**Can one lookup table cover every `reason` on a plugin content scan?** *I'm building a dashboard on the Claude Plugins API, and I planned to map each `content_scan.reason` value to a "problem found in plugin" label.*

A single table will mislabel some scans, because the meaning of `reason` depends on `status`. For a scan that is `completed` with `fail`, `reason` names the main concern the scan found. For a scan that is `errored`, the `content_scan` object has no `assessment`, and `reason` says why the scan errored. That value is not a concern the scan found. Branch on `status` first, as in this Python sketch:

```python
scan = version["content_scan"]
if scan is not None and scan["status"] == "errored":
    label = f"Scan error: {scan['reason']}"  # not a concern about the files
```